**Reusing your gcloud sign-in for Claude Desktop**

If you have run `gcloud auth application-default login`, the file it produced can serve as Claude Desktop's credential source for the Google managed Claude service. Only one credential source may be provided, and one is required. The app also needs a project ID and a region, where `global` is allowed. These go into GCP credentials file path, GCP project ID and GCP region on the Vertex AI credentials card, in the window under Developer → Configure Third-Party Inference….